Parents using a bedtime-story app complain that the dragon never makes it home: longer tales just stop. The developer suspects the prompt and keeps adding "finish the story" to it.

The Claude Messages API response shows the actual cause. When its `stop_reason` field, which reports why generation ended, equals `"max_tokens"`, the output reached the `max_tokens` limit set in the request. In Python:

```python
response = client.messages.create(
    model="claude-opus-5-6",
    max_tokens=1024,
    messages=[{"role": "user", "content": "Tell a long story about a lost dragon"}],
)
if response.stop_reason == "max_tokens":
    print("Response was cut off at token limit")
```

Two remedies exist. The app can raise `max_tokens`, or it can make another request to continue the response. If the request enables Resumable Messages (beta), under which a turn can span several requests, the app handles `max_tokens` with the Resumable Messages steps instead.